A logistics company on Claude Enterprise builds internal plugins for its dispatchers, and its organization already uses a customer-managed encryption key, meaning an encryption key that the company controls itself. The engineer who writes the plugin catalog sync wants to know which data depends on that key before designing the sync's error handling.

In the Plugins API, the key encrypts two kinds of content for every plugin version. The first is the version's files. The second is a set of five fields: `display_name`, `description`, `manifest_version`, `release_notes`, and `components`. Those five are the columns of the catalog that the engineer should mark as dependent on the key, together with any job that downloads a version's archive. While the key is unavailable, reads normally return the five fields as `null` and the other fields as usual. The Plugins API is available to Claude Enterprise organizations only.